`claude-for-financial-advisors:source-extract` is the subagent that the alts-brief skill in Anthropic's Claude for Financial Advisors plugin dispatches to read one investment platform at a time. It never resolves a household's identity. When it returns `IDENTITY MISMATCH`, the status for a read that found several candidates or a different household, the main Claude session is instructed to show the advisor the candidates, confirm which one is meant, and re-dispatch the read.